**Q: If I point srt at a specific bubblewrap binary and get the path wrong, I assume it won't quietly fall back to whatever `bwrap` is on my `PATH`. Correct?**

Correct. Anthropic Sandbox Runtime (`srt`) treats a `bwrapPath` that is not executable as a dependency error, and it tries no `PATH` lookup afterwards.

`bwrapPath` is a Linux-only option holding the absolute path to the `bwrap` (bubblewrap) binary, used instead of resolving `bwrap` on `PATH`. Its companion `socatPath`, also Linux only, gives the absolute path to the `socat` binary in place of resolving `socat` on `PATH`. The same rule covers it: a non-executable path is a dependency error with no fallback search.